**OK, my MCP tool call finished and I've got the data back. Is that what I show the user, or is there another step?**

A few steps remain. In an application that uses the Model Context Protocol (MCP) with Claude, the `CallToolResult`, which is the MCP server's reply containing the tool's results, isn't the final answer. Your server sends those tool results back to Claude. Claude then formulates a final answer from the data, such as the repository information that a GitHub MCP server returned. Last, your server delivers Claude's response to the user who asked the question.